Claude Duet handles a purchase request by finding the item and then asking the user to approve the purchase. A request for ink for the office printer is one example. With Link, Stripe's digital wallet, connected, the user approves the amount in either of two places: the Link mobile app or app.link.com. This flow is part of the beta announced on October 21, 2026.